An esports league's partnerships team keeps spotting small omissions in sponsorship-deal summaries, even though each deal goes to Claude through the Claude API in one request with room to spare. The developer had assumed that splitting documents only matters when they are too long.

Meta-summarization is worth testing here. The technique splits a document into chunks, has Claude summarize each one separately, and merges those summaries into a final one. Anthropic's sample sublease PDF fits entirely within Claude's context window, so the technique isn't strictly necessary for it. Even so, in the example code, which defaults to `claude-opus-5-6`, the chunked approach often captures important details that a single-summary pass missed.

For the league's short deals it is optional. It becomes essential in two cases: a document that exceeds Claude's context window, or multiple related documents summarized together.